**What `input_tokens` leaves out in Claude Code telemetry**

`input_tokens`, reported on Claude Code's `claude_code.llm_request` span and `api_request` event, does not include tokens read from or written to the prompt cache. The `"input"` type of the `claude_code.token.usage` metric has the same exclusion. This differs from the OpenTelemetry GenAI semantic conventions, which recommend an input total that counts both cache reads and cache writes.